Automatic retry in the Anthropic Python SDK resends a Claude API request after certain failures. The retried cases are connection errors, HTTP 408, HTTP 409, HTTP 429, and any status of 500 or above. Attempts are spaced with exponential backoff, meaning that the wait grows between tries. The default is 2 retries, which applies to a client created with no retry setting.

```python
import anthropic

client = anthropic.Anthropic()  # 2 retries by default
```